**`betaRefusalFallbackMiddleware()` in the TypeScript Claude SDK**

`betaRefusalFallbackMiddleware()` provides client-side refusal fallback (beta) for TypeScript, retrying refused requests on fallback models. State travels in the `fallbackState` request option:

```typescript
const requestOptions = { fallbackState: new BetaFallbackState() };
```

The middleware's `onError` option runs when a streamed refusal reaches your code. Its `kind` is `no_credit_token`, `chain_exhausted`, or `request_failed`. Unless you supply your own `onError`, the error is logged.